`display_title` labels an Agent Skill only when a Claude Skills API request sends the `skills-2025-10-02` beta header. It holds up to 64 characters and must be unique per workspace. Without that header, the label field is `display_name`, which allows up to 255 characters and has no uniqueness requirement. If you omit `display_name`, the API derives it from the `name` in the Skill's `SKILL.md` file.